**Poor fits for the Claude Cookbook compiled-rules moderation pattern**

The compiled-rules moderation pattern in the Claude Cookbook guide "Content policy enforcement with Claude", where Claude compiles policy prose into JSON rules for a deterministic engine, is a poor fit in two situations. The first is single-category detection with an industry-standard taxonomy, such as CSAM or violence; dedicated classifiers are the right choice there. The second is one-off classification with no expected policy changes, which a plain classification prompt handles more simply.